An insurance-quote chatbot has a Ruby backend that calls the Messages API and a separate agent on Claude Managed Agents. Neither shows up in the team's tracing tool, so engineers match log timestamps by eye.

OpenTelemetry export, launched in beta on October 14, 2026, was built for tracing Messages API requests and Claude Managed Agents sessions in an observability platform. It delivers spans, the units that make up a trace, from two places:

- The Claude SDK emits spans in Python, TypeScript, C#, Go, Java, PHP, and Ruby.
- The API sends spans after an OpenTelemetry destination is added in the Claude Console.

The Ruby backend is covered by the SDK route. For spans that come from the API itself, someone on the team adds the destination in the Claude Console.